Jonas, a new platform engineer at a travel company, is asked to equip a booking-support agent with things it can call. He opens the configuration and needs to know what kinds of entries are allowed.

In the Anthropic Terraform provider, which is public beta software, the `anthropic_beta_agent` resource represents a Claude Managed Agents agent. Its `tools` list holds the tool configurations available to that agent, with a maximum of 256 tools across all toolsets. An entry can use one of three optional blocks: `agent_toolset_20260401`, `custom` or `mcp_toolset`. The last one matters when the agent connects to MCP servers, because every server in `mcp_servers` must be referenced by an `mcp_toolset` in `tools`, and unreferenced servers are rejected. Jonas has no such servers yet, so he starts with the first block:

```terraform
resource "anthropic_beta_agent" "support" {
  model = { id = "claude-opus-5-5" }
  name  = "Booking Support"
  tools = [{ agent_toolset_20260401 = {} }]
}
```